The budget alarm at a small plant-identification app fired at dawn: its script had compared `"41280.000000"` with a $1,000 threshold and concluded that spending had exploded.

The unit was the bug. On the cost endpoint of the Usage and Cost Analytics API (beta), `GET /v1/organizations/analytics/cost`, both `amount` and `list_amount` are decimal strings in cents with six decimal places. The value `"41280.000000"` means $412.80 USD, well under the threshold. Parse the string and divide by 100 before comparing it with a dollar figure:

```python
from decimal import Decimal

client = anthropic.Anthropic()

rows = client.beta.organization.analytics.cost.list(
    starting_at="2026-09-01T00:00:00Z",
    ending_at="2026-10-01T00:00:00Z",
)

for row in rows:
    dollars = Decimal(row.cost.amount) / 100
    print(f"${dollars:.2f}")
```

With no grouping and no time bucket, this Python SDK call returns a single row that totals the whole range.